A nightly reconciliation job at a coworking-space booking company compares the accounts that consumed tokens against the accounts the team created. One `svac_...` ID never finds a match, and the developer suspects a paging bug.

The job is working correctly. That ID belongs to the Anthropic-managed service account under which Claude Managed Agents (beta) reports usage for sessions started with a workspace key or by a deployment. Anthropic creates one in each workspace where sessions run. The Admin API's service account endpoints don't return it, and it isn't listed with the service accounts that you create.

The Claude Console's **Usage** page (`platform.claude.com/spending/api-usage`) does show it. The **Account** filter lists it by ID, and with **Group by** set to **API key**, its usage carries the label **Managed Agents**.